The `"enabled"` thinking type selects extended thinking in the Claude API, where `budget_tokens` holds a budget that the developer picks. Claude Opus 4.6, Claude Sonnet 4.6, and Claude Mythos Preview all still accept it, although it is deprecated on the Claude 4.6 models. For these three models, consider switching to adaptive thinking, which lets Claude determine how much to reason and reliably performs better in Anthropic's evaluations. A Python SDK request in the older style:

```python
client = anthropic.Anthropic()

client.messages.create(
    model="claude-opus-4-6",
    max_tokens=16000,
    thinking={"type": "enabled", "budget_tokens": 10000},
    messages=[{"role": "user", "content": "..."}],
)
```